Someone browsing the Claude marketplace for a way to handle event tickets and orders from Claude will find a plugin whose tagline reads "Event platform for managing tickets, orders & more." That plugin is Ticket Tailor. It can be added to Claude, and its marketplace page sits at the address claude.com/marketplace/plugins/ticket-tailor.